During a handover at a game studio, Rafael is documenting the agent that helps the writers track story details. He has noted the settings for individual memory tools, but he still lacks the baseline settings and can't tell where they are reported.

For a Managed Agents agent on Amazon Bedrock, the `anthropic_beta_bedrock_agent` data source reports them in `tools.memory_toolset_20261030.default_config`. The data source is part of the Anthropic Terraform provider, `anthropics/anthropic`, which is in public beta. `default_config` is the resolved default configuration for agent tools. It is one object, whereas its sibling `configs` is a list, and it has two read-only attributes: `enabled`, a Boolean, and `permission_policy`, the permission policy for tool execution.

Rafael records those two values. Unlike an entry in `configs`, `default_config` has no `name` or `type` attribute.